The primary thread of a Claude Managed Agents (beta) session is its session-level event stream, found at `/v1/sessions/{session_id}/events/stream`. It carries a condensed view of activity across all of the session's threads. For subagents, the agents that the primary thread's agent delegates to, it reports when their work starts and ends, plus blocking events such as tool permission requests. Their full activity does not appear there.